**How "limited output" is defined**

"Limited output" means that end customers (your own customers) receive only what your product allows, such as listings from your catalog or answers about their own bookings. Its counterpart, open-ended output, means that they can have Claude produce almost anything: code, essays, or a video of any scene. The two terms answer one of the questions that classify a Claude offering as promptable or non-promptable. Limited output makes an offering non-promptable only when the product enforces the limit.